The IT manager of a bike-share operator refuses to make anyone owner of a Google Cloud project for a single setup job and asks which individual roles would do.

For customer-owned storage on Google Cloud Storage, where Enterprise Frontier Safeguards (beta) keeps a workspace's Sealed Safety Data in a bucket in your own cloud account, Project Owner works, and so does this complete set of roles on the project:

- `roles/storage.admin`
- `roles/cloudkms.admin`
- `roles/iam.roleAdmin`
- `roles/serviceusage.serviceUsageAdmin`

All four are required when Project Owner isn't granted. Policy changes need one more role, `roles/orgpolicy.policyAdmin`, held on the Google Cloud organization. Project Owner doesn't include it, so granting ownership wouldn't have covered policy changes either. Checking organization policies is the first part of setup, so the manager should identify who holds that role early.